**When the user ignores the buttons and types a sentence**

A tutoring company's essay-feedback agent, written with the TypeScript Agent SDK, offers students structured choices such as tone and target length. One student picks nothing and types, "Honestly, I just want help with my conclusion." Marek, who maintains the transcript viewer, needs to know where that sentence ends up and what Claude sees.

The place to look is the optional `response` string on `AskUserQuestionOutput`, the result of the `AskUserQuestion` tool. It is set when the user typed a freeform reply instead of answering the structured questions. When `response` is present, Claude receives "The user responded: …" in place of the per-question answer list. Marek's viewer should therefore check `response` first and show `answers` only when it is missing.

```typescript
import type { AskUserQuestionOutput } from "@anthropic-ai/claude-agent-sdk/sdk-tools";

function whatTheStudentSaid(out: AskUserQuestionOutput) {
  return out.response ?? out.answers;
}
```